# Questions and Answers: Regions in the Zoom Contact Center API

**Where are the region endpoints documented?**
The partner-built Zoom plugin in anthropics/knowledge-work-plugins has a Contact Center reference generated from Zoom's official API Hub OpenAPI document. It groups operations by tag, and Regions is one of those tags.

**How large is the Regions tag?**
It has 7 operations. For comparison, Queues has 35 and Recordings has 4.

**What does a full URL look like?**
The base URL is `https://api.zoom.us/v2`, and the paths in all three tags start with `/contact_center/`. Listing regions therefore looks like this:

```
GET https://api.zoom.us/v2/contact_center/regions
```

**Which calls list and create regions?**
Both use `/contact_center/regions`. GET has the operation ID `ListRegions`, and POST has the operation ID `CreateARegion`.

**How is a single region managed?**
The path `/contact_center/regions/{regionId}` takes three methods. `GetARegion` reads the region with GET, `UpdateARegion` updates it with PATCH, and `DeleteARegion` deletes it with DELETE.

**How are users placed in a region?**
A POST to `/contact_center/regions/{regionId}/users` assigns users to the region, under the operation ID `AssignUsersToARegion`. A GET to the same path lists the region's users. These two calls and the five above make up the 7 operations.

**Which scopes do the calls need?**
Scope names are defined per operation and frequently use granular names. The reference says to check the API Hub operation page for the exact scopes before implementation.